**Which apps show up in our Microsoft tenant for the Claude Microsoft 365 connector? I'm approving it in Entra and figured it was a single app.**

There are two, and a Microsoft Entra Global Administrator who approves without a Claude account has to add and approve each one:

- **M365 MCP Client for Claude**, app ID `08ad6f98-a4f8-4635-bb8d-f1a3044760f0`
- **M365 MCP Server for Claude**, app ID `07c030f6-5743-41b7-ba00-0a6e85f37c17`

Those IDs are what you use both when adding the apps to your tenant (your organization in Microsoft Entra) through Microsoft Graph Explorer and in the admin consent links afterward. Handling only one of them leaves setup unfinished; tell the Claude Owner that people can connect once both apps are approved.